**The `created_at` filters on List Events**

`created_at[gt]`, `created_at[gte]`, `created_at[lt]` and `created_at[lte]` are optional date-time query parameters of the Claude API's beta List Events endpoint for Managed Agents sessions, `GET /v1/sessions/{session_id}/events`. The `gt` form returns events after the given time and `lt` returns events before it, both exclusive. The `gte` form means at or after and `lte` means at or before, both inclusive. The names can mislead: all four are compared against the event's `processed_at` value.

```
GET /v1/sessions/{session_id}/events?created_at[gte]=2026-01-15T09:00:00Z
```